Finding out whether an MCP server exists for a product anywhere in the open ecosystem is the step that follows an empty `ToolSearch` result in Anthropic's Small Business plugin. There are two routes to the same underlying data. One is a public API that needs no authentication, fetched with `WebFetch`:

```
https://registry.modelcontextprotocol.io/v0.1/servers?search=<exact product name>
```

That route is the fallback. The build-connector skill has Claude use the `SearchMcpRegistry` tool instead whenever the host exposes it natively. Both routes query the MCP Registry.